**Concretely, what would a user see if they asked a Claude calendar agent to invite 15 people and the tool allows fewer?**

Anthropic's tool-using agent tutorial stages this case in Python with `claude-opus-5-6`. Its `run_tool` function, which executes tools by name, contains this check for `create_calendar_event`:

```python
if "attendees" in tool_input and len(tool_input["attendees"]) > 10:
    raise ValueError("Too many attendees (max 10)")
```

It also ends with `raise ValueError(f"Unknown tool: {name}")` for a tool name that it doesn't recognize. The loop catches the exception and returns its text in a `tool_result` marked `is_error`. In the expected output for a 15-person all-hands, `claude-opus-5-6` says that the calendar permits only 10 attendees per event, then offers two options: split it into two sessions, or have the user choose which 10 people to prioritize.